**What happens when a customer or order ID doesn't exist**

An unrecognized ID yields an ordinary return value instead of an exception in the Claude Cookbook's Python customer service agent for the Claude API, published April 3, 2024. The two lookups read from dictionaries of synthetic data, `customers` and `orders`, and supply a fallback string:

```python
return customers.get(customer_id, "Customer not found")
return orders.get(order_id, "Order not found")
```

The first line ends `get_customer_info` and the second ends `get_order_details`. Cancellation signals its outcome with a boolean: a known order (O1 or O2) gives `True`, any other ID gives `False`, and the function responsible is `cancel_order`.